**Seeing and changing which workspaces a service account belongs to**

When you hold a service account ID and want to view, extend or reduce its set of workspaces, the Anthropic Python SDK has a beta resource for the job. Viewing is a GET and adding is a POST, both on /v1/organizations/service_accounts/{service_account_id}/workspaces, while removal is a DELETE on that path followed by /{workspace_id}. The results are `SyncPageCursor[BetaServiceAccountWorkspaceMember]`, `BetaServiceAccountWorkspaceMember` and `WorkspaceRemoveResponse` respectively. These three operations are the `list`, `add` and `remove` methods of `client.beta.organization.service_accounts.workspaces`.

```python
# client: an Anthropic Python SDK client
page = client.beta.organization.service_accounts.workspaces.list(service_account_id)
removed = client.beta.organization.service_accounts.workspaces.remove(
    workspace_id, service_account_id=service_account_id
)
```